Priya runs a two-person startup that sells a scheduling tool, and she wants customers to connect their own Zoom accounts by clicking a button. The OAuth flows guide in the partner-built Zoom plugin, part of Anthropic's knowledge-work-plugins repository, starts User Authorization OAuth with an Express route that sends the browser to Zoom's authorization page. The route sets four query parameters: `response_type`, `client_id`, `redirect_uri` and `state`, a random value that is checked later on the callback.

```javascript
app.get('/auth', (req, res) => {
  const state = crypto.randomBytes(16).toString('hex');
  req.session.oauthState = state; // Store for verification

  const authURL = new URL('https://zoom.us/oauth/authorize');
  authURL.searchParams.set('response_type', 'code');
  authURL.searchParams.set('client_id', process.env.ZOOM_CLIENT_ID);
  authURL.searchParams.set('redirect_uri', process.env.ZOOM_REDIRECT_URL);
  authURL.searchParams.set('state', state);

  res.redirect(authURL.toString());
});
```

Priya supplies `ZOOM_CLIENT_ID` and `ZOOM_REDIRECT_URL` as environment variables. After the redirect, her customer sees Zoom's "Allow" page.